`127.0.0.1` is the default bind address in `src/main.ts` of the Chat SDK × Claude Managed Agents quickstart. Loopback was chosen because an open port would let any visitor start research turns on the owner's bill, see the list of sessions and replay what was said in them. Those risks exist because the demo does not tell users apart: everybody is admitted as the same `local` user, an arrangement safe only on `localhost`. The function responsible for this permissive identity check is the demo's `getUser`.